**Our settings screen offers every effort level for every model. Is there a way to show only the valid ones?**

Use `capabilities.effort` from the Claude Models API (`GET /v1/models`). Its `supported` boolean tells you whether the model supports effort (reasoning_effort) at all, and there is a separate entry for each level: `low`, `medium`, `high`, `xhigh` and `max`. Each entry carries its own `supported` boolean, so you can build the menu from the levels marked true. Treat `xhigh` carefully, because it is the one level whose entry may be null instead of an object.